Mei wants a chronological chart of her startup's Claude spend. She asked for rows sorted by time, yet the biggest spender still came first. On the Claude API's Get Cost By Dimension endpoint, `order_by=time` takes effect only when `time_bucket_width` is set. Without it, `time` behaves the same as `amount`. With buckets, rows follow the time bucket in the `order` direction, newest first by default, and within a bucket they are sorted by `amount`, highest first. For oldest first she adds `order=asc`.

```http
GET /v1/organizations/analytics/cost?starting_at=2026-09-01T00:00:00Z&ending_at=2026-09-08T00:00:00Z&time_bucket_width=1d&group_by[]=model&order_by=time&order=asc
anthropic-beta: analytics-usage-cost-2026-08-24
```

The endpoint is in beta, needs an Admin API key or an API key with the `read:analytics` scope, and answers organizations with HIPAA readiness enabled with a 400 error.